**The body field alone is not the whole request**

A follow-up turn that points at an earlier Claude response, in place of resending history, puts this in its `/v1/messages` body:

```json
"thread": {"type": "continue", "previous_message_id": "<previous id>"}
```

Something else is needed outside the body. Continuing a server-held conversation is part of message threads, which are still in beta, so the request must also carry the feature's required beta header, whose value is `message-threads-2026-08-12`.